A commuter app that checks ferry timetables streams Claude's responses, and its developer has written a buffer that stitches scraps of JSON together and fires a browser action the moment one parses. In the logs, the scraps never appear.

That is expected with the browser use tool (`browser_toolset_20260801` in the Messages API). When the response is streamed, the `input` of each member tool call, such as `{"url": "https://example.com/docs"}` for `navigate`, arrives whole in one `input_json_delta` and isn't broken into fragments.

The timing in the app needs to change as well. A turn may contain several calls, called a batch action, and the application should wait for the turn to finish before running any of them. It collects the calls while the stream is open, and after the turn ends it executes them sequentially in the order they appeared and returns one `tool_result` for each.